A logistics company wants its finance dashboard to show Claude spend split by team project and by cost code. The developer wrote the integration months ago, and the new breakdown isn't behaving as expected.

That breakdown is reporting by project and project tag in the Usage and Cost Analytics API on Claude Platform. A project tag is a key and value on a project, such as a cost code. The feature is in beta, and its beta header is `analytics-usage-cost-2026-08-24`.

Troubleshooting starts with the tooling. If the dashboard calls the API through a client SDK, the developer should confirm that it's the latest version. The same check applies to scripts that use the `ant` CLI. After that, the developer can move on to the specific symptom: a `400` error, rows with null values, or rows that don't add up to the total.